**Do I need to build a team of subagents before I can add an advisor in Claude Managed Agents? And can I give the advisor its own system prompt?**

No to both. The advisor, a model the session's primary thread consults mid-turn, works with or without a roster (the list of agents a coordinator can delegate to). Its configuration in the Managed Agents beta has exactly two fields, `type` and `model`, which leaves no place for a system prompt:

```python
multiagent={
    "type": "multiagent_20261001",
    "advisor": {"type": "enabled", "model": "claude-opus-5-6"},
}
```

That Python fragment shows the placement as well: `advisor` is its own member of the `multiagent` block. It is never an entry in `subagents.predefined_agents` or `workflows.predefined_agents`, even when the agent also has a roster.